A site reliability engineer named Tobias wrote a small shared HTTP helper that adds only authentication to Claude API calls. When he used it to look up a company-level webhook by ID, he got `404` and began to suspect a typo in the path.

The path was fine. The Claude API's organization webhook endpoints, which are webhook endpoints belonging to an organization rather than a workspace, are in beta, and every request to them must carry `anthropic-beta: webhooks-2026-10-07`. Without that header the API answers `404`, exactly as if it did not exist. Tobias adds the header:

```bash
curl https://api.anthropic.com/v1/organizations/webhooks/$WEBHOOK_ENDPOINT_ID \
    -H 'anthropic-beta: webhooks-2026-10-07' \
    -H "Authorization: Bearer $ANTHROPIC_API_KEY"
```

If `404` persists, Anthropic may not yet have turned the feature on for his organization. The feature is also unavailable to organizations with HIPAA readiness enabled.